What happened, and to which resource: that is all a Claude Managed Agents webhook tells your server. The contents of the resource are left out, which is why the payload is called thin. Getting the current state takes a second step, a fetch by ID. For an idle session, the delivery looks like this (abridged), and Python code then passes the session ID to the beta method `client.beta.sessions.retrieve(data.session_id)`.

```json
{
  "type": "event",
  "data": {
    "type": "session.status_idled",
    "session_id": "session_01XYZ..."
  }
}
```